**I'm writing a cleanup script that lists workspaces on Claude Platform on AWS and archives old ones. Should I swap the `anthropic-workspace-id` header for each one I archive?**

There's no need. Inference and resource requests on Claude Platform on AWS use that header to name their target workspace, but the Admin API workspace endpoints don't require it.

They find their target in two other ways. Create and list act on the organization as a whole, so no particular workspace is named. Get, update, and archive take the workspace ID in the URL path. Your script can list the organization's workspaces, pick the IDs it wants (values such as `wrkspc_01AbCdEf23GhIj`), and put each ID in the path of its archive call.